**My `tui` setting says fullscreen, yet ever since a fullscreen launch failed, Claude Code opens in the old renderer. I thought a saved setting always wins?**

Not in this case. Once a fullscreen start fails on a machine, Claude Code turns fullscreen rendering (a research preview) off there and starts you in the classic renderer. From then on it disregards the saved `tui` setting. The `CLAUDE_CODE_NO_FLICKER` environment variable is different: Claude Code continues to respect it after a failed start, because it ranks above the failed-start rule. To try fullscreen again on that machine, launch with:

```bash
CLAUDE_CODE_NO_FLICKER=1 claude
```